**What is sent on every request**

Halima, a technical writer, set Claude Code to respond as a writing assistant using several pages of voice instructions, and her project file of standing rules is long as well. She wants to know which of her customizations she pays for continually in context.

Both of them. CLAUDE.md files hold persistent project instructions, and the content of each file that loads at session start costs context on every request. Her voice instructions are an output style, which sets Claude's role, tone, and response format for a session. The active style's full instructions also count on every request.

Output styles load at session start and again when you switch styles. The Default style loads nothing, so switching to it removes the style's share. For CLAUDE.md, Halima can move occasional reference material into skills, which load on demand.